One step of a price-comparison agent checks 25 shops at once, adding 25 calls and 25 answers to the history. Having heard that very long turns can lose track of saved context, the developer fears that this step will always be billed in full.

The Claude API's prompt cache has a 20-block lookback window, which can miss the previous cache entry when a single turn appends more than 20 positions. Positions are counted differently from blocks. A run of consecutive `tool_use` blocks collapses to one position, and so does a run of `tool_result` blocks. The 25 back-to-back calls and their 25 back-to-back results therefore use two positions, well under the limit.

A turn that really does append more than 20 positions calls for explicit `cache_control` markers on content blocks, because automatic caching (the top-level `cache_control` field) can miss the earlier entry. A drop in `cache_read_input_tokens` after such a turn is worth checking.